**Why would trimming tokens speed up Claude, and how do I know when I've trimmed enough?**

The model has to process every token you send and generate every token it returns, so a request with fewer of them finishes faster. That holds on both sides of a Claude API call: the input prompt and the expected output are each worth minimizing, provided performance stays high.

As for the stopping point, expect that it may take some experimentation. You're balancing prompt clarity, output quality and token count. For a product-description generator, you might drop repeated instructions from the prompt, ask for one paragraph in place of three, and then check whether the results still meet your bar. Restore whatever turned out to be necessary.